**Update External Key on Google Cloud (Anthropic managed)**

Update External Key on Google Cloud (Anthropic managed) is served from `claude.googleapis.com`. The URL names the project, the `global` location and `claudeOrganization/invoke`, followed by the usual `/v1/organizations/external_keys/` path and the key's ID. The bearer token in the `Authorization` header comes from `gcloud auth application-default print-access-token`, sent along with the content type and version headers.

```bash
curl https://claude.googleapis.com/v1/projects/$ANTHROPIC_GOOGLE_CLOUD_PROJECT/locations/global/claudeOrganization/invoke/v1/organizations/external_keys/$EXTERNAL_KEY_ID \
    -H 'Content-Type: application/json' \
    -H 'anthropic-version: 2026-10-21' \
    -H "Authorization: Bearer $(gcloud auth application-default print-access-token)" \
    -d '{}'
```